**Design note: what a hill-climbing runner records and what the report derives**

The on-disk layout for eval hill-climbing of a Claude-powered app (the `/claude-api hillclimb` workflow) separates raw observations from computed numbers. The runner stores per-case rows in `results.jsonl`, and three kinds of numbers are calculated from those rows later.

*Aggregate statistics.* Each variant directory, such as `baseline/` or `v1/`, has a `summary.json`. Despite the name, it carries no totals or averages. It is a header for that variant in the report, with optional fields such as `description`, `target` and `suspicious`. The report recomputes aggregates from the rows.

*Scores across rounds.* `trajectory/scores.tsv` is a grid in which rows are cases, columns are rounds, and a cell is the case's mean score on the primary metric. The report builder produces it, and the full and lite builders do so identically. Because the runner never writes the file, it cannot drift away from the results.

*Cost.* The runner performs no cost calculation. A row's `cost_usd` is its `model` × `usage`, with `judge_model` × `judge_usage` added when present. The full report viewer does the derivation if it is on disk. Without it, the value is computed row by row when reporting, from model prices, counting cache writes at 1.25× the input price. The `$/run` and `spend` figures in the status table come from here.

This design puts one duty on the runner: `model` has to be the value in the API response and not the configured one, so that switching models cannot leave a stale rate attached to a row.